**The address that works in the terminal but not in the browser**

Marco built a tool server for his hobby board-game site, and Claude Code calls it without trouble at `http://localhost:3000/mcp`. Encouraged, he pastes the same address into claude.ai to add it there, and Claude can't connect. He tries the Claude desktop app on the very same laptop and gets the same result.

Nothing is wrong with his MCP server, the program that gives Claude tools and appears to users as a connector. The difference is where the connection starts. When a connector is added by URL on claude.ai, in the Claude desktop and mobile apps, or in Cowork, Claude connects from Anthropic's infrastructure over the internet. A `localhost` address can't be reached from there, even when the app is open on the machine running the server. Claude Code worked because it runs locally alongside the server. For those other surfaces, Marco needs a public HTTPS URL.